**SECURITY CONSIDERATIONS in sample maintenance notes**

SECURITY CONSIDERATIONS is one block of the sample MAINTENANCE NOTES comment that the plugin-dev command-development skill shows for Claude Code slash commands. It records three practices for the example command. Every input is validated to prevent injection. The `allowed-tools` frontmatter field limits the command's Bash access. The command file contains no credentials. In the sample the block is written this way:

```markdown
SECURITY CONSIDERATIONS:
  - Validates all inputs to prevent injection
  - Uses allowed-tools to limit Bash access
  - No credentials in command file
```